The Google Cloud project is the place where IAM roles such as `roles/claude.user` are granted for Claude Models on Google Cloud (Anthropic managed). The place where a permission is checked is different: it is either a workspace or the Anthropic organization. For example, `messages.create` is a permission on workspace resources, whereas `usageAnalytics.list` is checked on the Anthropic organization.